**Planning note: adding a task budget when a prototype moves to the Messages API**

A developer has tried out a refactoring workflow in Claude Code and now wants to rebuild it as a Python service in which Claude regulates its own token use.

*Where the feature exists.* Task budgets, which give Claude an advisory token allowance for a full agentic loop, are offered only through the Messages API. They are in beta, and a request needs both a supported model and the header `task-budgets-2026-03-13`. The set of supported models varies by platform: Claude Opus 5.6 qualifies on the Claude API and Claude Platform on AWS, but not on Microsoft Foundry hosted on Azure.

*Where it doesn't.* Claude Code and Cowork have no task budgets. Neither does Claude Managed Agents. A team that builds there caps spend with session budgets, whose amount is given in cents ("500" is $5).

*First milestone: a baseline.* The service should run without a budget at first, since the proper size follows from the amount of work the loop actually performs. The measurement call in the Python SDK omits `task_budget`:

```python
client = anthropic.Anthropic()

response = client.messages.create(
    model="claude-opus-5-6",
    max_tokens=4096,
    messages=[
        {"role": "user", "content": "Review the codebase and propose a refactor plan."}
    ],
)

print(response.usage.output_tokens)
```

`response.usage.output_tokens` counts the text, thinking and tool calls that Claude generated in this request. The service logs it for every request and sums it per task. It also adds the tokens in the tool results it appends between requests. Repeating this over a representative sample of tasks yields the data for sizing.

*Second milestone: enable the budget.* Requests switch to `client.beta.messages.stream`, pass `betas=["task-budgets-2026-03-13"]`, and carry `task_budget` inside `output_config`.